A talent director at a consulting practice brings in a class of trial hires each summer, and only a handful ever stay on. He wonders whether selecting people by what they can show, and giving less weight to their paperwork, would change how many end up in permanent roles.

Anthropic's case study on Skillfully reports a figure that bears on his question. Skillfully runs Claude-powered job simulations and picks out candidates by the skills they demonstrate in them. According to the case study, those candidates were 10x more likely to convert to full-time hires than candidates found through conventional resume-driven methods. The number is Skillfully's result as the case study presents it, and it compares conversion to full-time employment between skills-based selection and resume screening.